**Forum thread: "cost-optimize made me build an eval. What now?"**

**Question.** I ran `/claude-api cost-optimize` on my Claude-powered FAQ bot and ended up building an eval. I have a baseline score. Do I pick a new command? And how much will this add to my repo?

**Accepted answer.** No new command is needed. Eval building, the process behind `/claude-api build-eval`, can serve as a sub-step of `/claude-api cost-optimize`, `/claude-api latency-optimize`, `/claude-api hillclimb` or `/claude-api migrate`. When one of them sent you there, you settle whether to commit the eval and then return to that workflow. For you that means going back to `/claude-api cost-optimize`, the command for cutting spend while quality holds.

For the size, count the files and bytes in `.claude/hillclimb/<flow>/` two times, first including `traces/` (the transcripts) and then excluding it. Add your runner and input files to each total, whatever directory they are in.

**Follow-up.** Can I also commit the full report viewer?

**Reply.** Only if it is on your disk. The full viewer consists of `build-report.mjs` plus `lib/`, and it comes to about 1 MB.

**Another reader.** My spend is fine but my bot answers slowly. I started with `/claude-api build-eval` directly, to check a speed-up.

**Reply.** Your follow-on is `/claude-api latency-optimize`, which reduces response time while quality holds. Someone who started the same way in order to lower spend would go to `/claude-api cost-optimize`.